**Advanced file analysis in Chat (Claude Desktop on 3P)**

Advanced file analysis lets Claude run code against attachments in a Chat conversation in Claude Desktop on third-party (3P). Inside a project, Claude can also run code against files in the project's folders. The feature is useful for spreadsheets, PowerPoint files, and other formats that need parsing, as well as for inline data analysis on attached data. Without it, Chat reads attached files only in the formats that Claude understands natively.